**When Claude Code lets a model edit a file it hasn't read**

Editing an unread file in Claude Code is possible only on models newer than Claude Opus 4.6 and Claude Haiku 4.5, and only if the Read tool is available and reading that file would not trigger a permission prompt. With Opus 4.6, Haiku 4.5, or an older model, the read is always needed. Where a read is needed, it must happen in the current conversation, and one that ended early with a `PARTIAL view` notice doesn't count. This rule is the Edit tool's read-before-edit check.